**Q: Which events tell me that someone changed a Claude Security scan project, like swapping repos or rolling back the threat model?**

The Compliance API feed (`GET /v1/compliance/activities`) covers both. For repositories, `claude_security_scan_project_asset_added` and `claude_security_scan_project_asset_removed` record one being added or removed, and `claude_security_scan_project_asset_updated` records a change to its scan settings, such as its branch or directories. `claude_security_scan_project_ownership_transferred` records ownership of the project passing to a member of the organization.

A project's knowledge documents, such as its threat model, have four types: `claude_security_knowledge_document_created`, `claude_security_knowledge_document_deleted`, `claude_security_knowledge_document_updated` and `claude_security_knowledge_document_version_restored`. The last one is your rollback: an earlier version was written back as the document's newest version.